**Questions and answers: Semgrep's direction for AI-powered development**

These answers follow Anthropic's customer case study of Semgrep, a cybersecurity company that uses Claude in Amazon Bedrock.

*What does Semgrep want building software with AI to look like?*
Staff Engineer Bence Nagy gave the goal when discussing Semgrep's open-source Model Context Protocol (MCP) tool: “We want to create a world where you can build an entire project with AI and be confident it’s secure and functional.”

*How can a language model use Semgrep's scanner?*
It can do so through an MCP server, which lets large language models (LLMs) dynamically call Semgrep as a tool. According to the case study, this is possible because Semgrep's core SAST (static application security testing) engine is fast, transparent and source-based.

*What was Semgrep still building at the time?*
The company was developing organizational memory features to enhance contextual security. Nagy described them as systems that learn from developers' comments and decisions in order to understand facts about a codebase that are not obvious.

*What result does Semgrep expect from that memory?*
Developer comments and decisions are a form of institutional knowledge. The case study says that, by capturing this knowledge, security assessments become more intelligent over time.

*Who is meant to benefit?*
Semgrep's stated aim extends beyond its own customers. Through the MCP tool and the organizational memory features, it aims to ensure that AI speeds up development while security is maintained, giving the entire software industry both speed and safety.